Stress analysis of a bracket design takes several minutes in a mechanical engineer's Python assistant. Its developer pauses the program every time Claude asks to wait, and sometimes it hangs with nothing in progress or delays a quick materials lookup.

Async tools on the Claude Messages API include a wait tool, declared in `tools`, which the application answers itself. Anthropic's example Python loop picks the timing from three cases:

- **Only `wait`, no call running:** it answers right away.
- **`wait` together with another tool:** it answers every call right away, since holding the wait call would delay the other tool's first result.
- **Only `wait`, a call running:** it holds the wait call, leaving it unanswered until a running call finishes or the time limit passes. The wait answer and the late results, meaning results sent after the `"running"` one, then go in one message.